**So this is odd. My Go program calls Claude Opus 4.7 with adaptive thinking, and I get thinking blocks back, but every one prints as blank. Did I break my parsing?**

Most likely your parsing is fine and you're seeing the default. On Fable 5/5.1/5.2, Mythos 5/5.1/5.2, Opus 4.7+ and Sonnet 5+, the thinking display setting defaults to omitted, so each `ThinkingBlock` comes back with empty text. Visible reasoning is an opt-in on these models.

In the Anthropic Go SDK, set `Display` on `ThinkingConfigAdaptiveParam`:

```go
adaptive := anthropic.ThinkingConfigAdaptiveParam{
    Display: anthropic.ThinkingConfigAdaptiveDisplaySummarized,
}
thinking := anthropic.ThinkingConfigParamUnion{OfAdaptive: &adaptive}
```

Assign `thinking` to the `Thinking` field of your `anthropic.MessageNewParams`. With the summarized display selected, the block's `Thinking` field carries text that you can print.